Two headings in the law-student plugin's config, `## Who's using this` and `## Available integrations`, record the user's role and the state of their connectors. What is stored there affects the way the plugin operates and leaves the range of things it can do unchanged. Both are filled in from the answers to a pair of questions that open the setup, which the cold-start-interview skill in Anthropic's claude-for-legal repository labels Part 0.